Deciding whether a tool may be called by Claude directly, by code in a code execution sandbox (programmatic tool calling), or by both comes down to one property on the Claude API tool definition: `allowed_callers`. Most tools support it, with a few limits. MCP connector entries of type `mcp_toolset` don't offer it, and the wait tool `wait_20261101` doesn't either. Computer use and browser use through `computer_toolset_20260801` and `browser_toolset_20260801` are limited to direct calls, since `["direct"]` is the sole `allowed_callers` value those toolsets accept.